**Overriding the Bedrock endpoint in a Claude Code workflow**

To point Bedrock requests at an endpoint other than the default, set the environment variable `ANTHROPIC_BEDROCK_BASE_URL`. Without that override, the address comes from `AWS_REGION`, so a workflow in `us-west-2` gets `https://bedrock-runtime.us-west-2.amazonaws.com` with no URL written by hand. Both variables govern the Amazon Bedrock API endpoint used by the Claude Code Base Action, `anthropics/claude-code-base-action`, the GitHub Action for running Claude Code in GitHub Actions workflows.